The policy-diff skill in Anthropic's claude-for-legal repository requires Claude to tag each regulatory citation, cross-reference and policy excerpt with its origin. There are four tags:

```
[<regulator or research tool>]
[web search — verify]
[model knowledge — verify]
[user provided]
```

The first marks items retrieved from a primary source, policy library or MCP tool. The others mark web results, recall from training data and text pasted by the user. Anything tagged `verify` carries higher fabrication risk and should be checked first. The tags are never stripped or collapsed in the output.